A prototype that tried out a Claude Managed Agents session (beta) from the terminal may later grow into a product feature. At that point it might have to answer `agent.custom_tool_use` and `agent.tool_use` events, pick the stream back up after a dropped connection, or dedup what it received against `events.list`. The shell loop around the `stream` and `send` subcommands of `ant beta:sessions:events` in Anthropic's CLI was meant for exploration and demos. Code with any of those requirements should use the SDK.